Scanned business cards pile up after every trade show, and a sales team's PHP importer has Claude turn their text into contacts. The developer's prompt pleads for "a real email address, nothing else" in one field, backed by a hand-written regular expression.

A better place for that rule is the schema. Structured outputs is the Claude Platform feature that shapes Claude's JSON reply to a schema, and the Claude PHP SDK sets a string's format through the `format` argument of the `#[Constrained]` attribute:

```php
use Anthropic\Lib\Attributes\Constrained;
use Anthropic\Lib\Concerns\StructuredOutputModelTrait;
use Anthropic\Lib\Contracts\StructuredOutputModel;

class Contact implements StructuredOutputModel
{
    use StructuredOutputModelTrait;

    #[Constrained(format: 'email')]
    public string $email;
}
```

`format` belongs to the API-enforced group: it is included in the schema that is sent, and the API enforces it. That sets it apart from `minLength` or `maxLength`, which the SDK drops from the sent schema and validates against the response itself.